Grace manages two small pods that she thinks of as one team. Her weekly table is missing a rep for one week, and her team appears on two lines. The manager-report skill in the Common Room plugin explains how to read both oddities in `commonroom_query_analytics` results.

According to the skill, a missing rep, week or segment row means 0, so the absent week is a week with a count of zero. Rows grouped by `team` show each rep's own team, which is why sub-teams appear separately. Since Grace thinks of the pods as one team, Claude should roll those rows up.

The skill also covers a rejected query. On a 400 error, the message names the allowed combination, and Claude is told to fix the query and retry once.